**If we leave Claude Sonnet 5.5, what else is current besides Claude Sonnet 5.6? Quick rundown, please.**

Three more models, each with a 1M-token context window and 128K max output, just like Claude Sonnet 5.6. Prices are input / output per million tokens, and default effort is the effort parameter's default on the Claude API.

| Model | Price | Adaptive thinking | Default effort | Knowledge cutoff |
| :-- | :-- | :-- | :-- | :-- |
| Claude Fable 5.2 | $8 / $40 | Always on | `high` | June 2026 |
| Claude Opus 5.6 | $4 / $20 | Always on | `medium` | October 2026 |
| Claude Haiku 5.5 | From $0.10 / $0.50 | Supported | `medium` | June 2026 |

Adaptive thinking means that the model decides how much to think, steered by effort.